# Checklist: identity setup for programmatic access to an MCP tunnel

Programmatic access is the recommended way for a tunnel stack, the software that you run inside your network for an MCP tunnel, to authenticate to the Tunnels API. MCP tunnels on Claude Platform are in research preview and require an access request.

The mechanism is Workload Identity Federation. Your stack mints short-lived API tokens from your identity provider, fetches the tunnel token, and generates and registers a CA certificate without manual steps. Confirm each item below before you turn it on in the Claude Console.

- [ ] **Permission.** Your role can manage federation rules. Otherwise the **Set up programmatic access** toggle never appears in the tunnel creation flow, and the stack falls back to the manual flow.
- [ ] **Issuer.** Your organization has a registered OIDC issuer for the identity provider whose tokens the stack will present. A Kubernetes cluster, AWS IAM, Google Cloud and GitHub Actions are examples. Missing issuers are added on the **Issuers** tab of the Workload identity page (`platform.claude.com/keys/workload-identity`).
- [ ] **Rule.** A federation rule carries the `workspace:manage_tunnels` scope. It doesn't have to exist in advance: the toggle starts off, and once you enable it the **Federation rule** picker lets you choose such a rule or click **Create federation rule** to make one inline.
- [ ] **Workspace membership.** The Tunnels API decides access from the workspace memberships of the rule's service account. For a tunnel outside the organization's default workspace, add that service account to the tunnel's workspace.
- [ ] **Workspace ID at deploy time.** In that same non-default case, supply the workspace ID when deploying: `api.wif.workspaceId` with Helm, `ANTHROPIC_WORKSPACE_ID` with Docker Compose.

Any team that can't meet these items can skip programmatic access and provide credentials by hand, which is also supported.